Kofi, a UX researcher at a farm-equipment marketplace, was skeptical of letting an assistant near his interview data. He wanted to know which research methods it drew on before he tried it on his growers' interviews.

The relevant piece of Anthropic's Product Management plugin is the `user-research-synthesis` skill, and it covers four areas: thematic analysis, affinity mapping, persona development and opportunity sizing. Kofi could check those four against the steps he already follows, from finding themes and grouping observations through to describing user types and judging how large an opportunity is. The plugin's command for research work is `/synthesize-research`, which synthesizes user research from interviews, surveys and tickets. The plugin lives in Anthropic's knowledge-work-plugins repository and is primarily designed for Cowork, though Claude Code runs it too.